**Reviewing a PR that sets `cache_control` once on the whole Claude API request. It never says what to cache. How does the API decide?**

That PR uses automatic prompt caching. When `cache_control` appears as a top-level field of the request, the Claude API caches the last cacheable block of that request. The developer doesn't mark any block, which is why this is the simplest form of prompt caching. In the TypeScript SDK it amounts to one added line on `client.messages.create`:

```typescript
const response = await client.messages.create({
  model: "claude-opus-5-6",
  max_tokens: 16000,
  cache_control: { type: "ephemeral" }, // caches the last cacheable block
  system: largeDocumentText,
  messages: [{ role: "user", content: "Summarize the key points" }],
});
```

Expect full cost on the first request. Subsequent requests pay less for the cached portion.